Sunniva, a marine microbiologist, doubts that describing herself to an AI changes anything. She would rather run a quick controlled comparison than take a colleague's word.

The Claude Academy course AI Fluency for Scientists (beta) includes that experiment in lesson 7, a 5-minute exercise on context, meaning everything Claude reads before it replies. She opens claude.ai in two browser tabs and asks the same question in each. The first tab gets the plain prompt:

```
Search for credible sources that show how people have used AI to transform how they work.

Give me a table: what they did, what evidence there is that it worked, and a link.
```

The second tab gets the same request with more context: her role, her research area and the kinds of sources she wants. When both tabs have finished, she puts them side by side and compares the two answers.